Ye-jin Tan leads a small backend team that stores events in ClickHouse and writes its services in JavaScript. She wonders what one plugin would actually give her developers, since some of them work with local data files and others write client code. The ClickHouse Best Practices plugin in Claude's marketplace answers this under "What's included," where its listing names six skills, each with a short description of when it is used. The six are chdb-datastore, chdb-sql, clickhouse-architecture-advisor, clickhouse-best-practices, clickhouse-js-node-coding and clickhouse-js-node-rowbinary. The two chdb skills deal with tabular data and SQL over files and databases, two skills cover architecture and rule-based review, and the two js-node skills concern the Node.js client and the RowBinary format. Ye-jin can match each teammate's work to a skill from that list.